**Finance wants the cap for one of our seat tiers changed every quarter. Which `scope` value do I send to the Spend Limits API for a tier?**

There isn't one you can write. The Spend Limits API, available to Claude Enterprise organizations only, writes a single kind of limit: the per-user override, a cap attached to one member with a scope like `{"type": "user", "user_id": "user_01AbCdEfGh"}`. Defaults for a seat tier, a group or the whole organization are configured in claude.ai Organization settings, so the quarterly change has to be made there.

The API can still show you the result. `GET /v1/organizations/spend_limits/effective` returns the limit that applies to each member, using an Enterprise Admin API key with the `read:spend_limits` scope.